**Code review flagged the line order in my driver's `close` method. Does it matter whether `super().close()` comes first or last?**

It matters, and the call goes first. For a subclass of `BetaAbstractBrowserToolset20260801`, the base class of Claude's browser toolset (beta in the Python and TypeScript SDKs), running the base class's `close` first ensures that no call is still using the browser when it closes. Only afterward do you shut down the backend, your own wrapper around the automation library, and only if it is still open:

```python
def close(self) -> None:
    super().close()
    if not self.backend.closed:
        self.backend.close()
```

TypeScript follows the same sequence inside `override async close(): Promise<void>`. It starts with `await super.close();` and then runs `await this.backend.close();` when `this.backend.closed` is false.